**How Claude Opus 5.5 prioritizes audit findings**

Claude Opus 5.5 weights the findings of a visual asset audit according to which rules you call mandatory and which you call tolerable. State this in the prompt or in the project instructions. For example, say that legal copy is non-negotiable but a hex within a few points is acceptable. Opus 5.5 then treats legal violations as high priority and near-miss colors as lower, so the Claude Cowork output is already sorted for triage.